**We're evaluating models for our own agent. What criteria did Anything use when it picked Claude?**

Anything ran structured evaluations, and Anthropic's case study lists four criteria. The first was compliance with user instructions. The second was the ability to build relatively complex applications. Third came performance across many rounds of tool calling and error correction in long conversations, and the fourth was precision and recall with minimal hallucinations. Co-founder Marcus Lowe described the result this way: "Claude models came out on top in those evaluations, so they became the best fit for our agent architecture." These were Anything's own evaluations, aimed at an agent that builds complete products for non-technical users.